Standing repricing rules and price bands live in the host's configuration, not in the merchant agent of Anthropic's commerce-agents repository, which sees them only through the allowed range and caps in pricing context (the output of `get_pricing_context`). A floor within those limits can have two origins, the item's cost or a rule set by the store. When that floor settles the answer, the pricing-promotions skill has Claude tell the operator which origin it is, and the field that records it is `min_price_basis`.